Beatriz is validating click requests for an agent that works on a seating-chart site, and she sees two different ways of saying where to click. Both are valid. In the browser toolset of Anthropic's beta Messages API, a `BetaBrowserClickTarget` is either an element reference (`BetaBrowserRefTarget`) or a point (`BetaBrowserCoordinateTarget`). The point form has `type: "coordinate"`, `x` for pixels from the left edge of the viewport and `y` for pixels from the top edge. Both have a minimum of 0 and use the same frame as a full-viewport screenshot.

```json
{ "type": "coordinate", "x": 320, "y": 180 }
```

```json
{ "type": "ref", "ref": "ref_7" }
```

Her validator can branch on `type` and reject negative `x` or `y` values.